**How Claude Code GitHub Actions reaches Claude through a cloud account**

Claude Code GitHub Actions runs Claude Code inside a GitHub workflow, through a step that uses `anthropics/claude-code-action`. Left at its defaults, the action sends its model calls to the Claude API. An organization can route that inference through its own cloud account instead, and three providers are supported: Amazon Bedrock, Google Cloud's Agent Platform, and Microsoft Foundry. The right one is whichever already gives the organization access to Claude models. The setup steps are the same for all three except for the configuration on the cloud side.

Two changes move inference to the cloud account. The first is a provider input on the action, which names the cloud to use. The second is a trust relationship: the cloud account is configured to accept the workflow's OpenID Connect (OIDC) token, which GitHub issues to the workflow.

That token is how the workflow authenticates. Each run presents it and receives short-lived cloud credentials in return, so the repository holds no long-lived cloud credential.

Once the prerequisites are met (repository admin access, permission to create cloud identity resources, and Claude model access), the integration consists of four things that you create in order:

1. A GitHub identity, which the action uses to push commits and post comments.
2. The cloud-side trust configuration that accepts GitHub's OIDC token.
3. The repository secrets, which hold values such as a role ARN, a service account address, or a client ID.
4. The workflow file, for example `.github/workflows/claude.yml`.